How can the operator of a podcast-transcription service tell that its agents are really finished before an upgrade? Watching CPU graphs has been the habit so far, and a few workers live on separate machines.

Self-hosted Claude Managed Agents has a direct check. First, stop clients from sending messages. Then, in a terminal that points to your server, repeat this command until no session is running:

```bash
ant beta:sessions list --status running
```

If a session doesn't finish, interrupt the agent.

The separate machines need one more step. For workers that run outside the sandbox chart on Kubernetes, or outside the stack on Docker Compose, stop each of their sessions gracefully. Send those requests to your own server, not to `api.anthropic.com`. The workers are drained when no work item has the status `stopping`.